A maximum of 2000 applies when creating HubSpot CRM associations (links between records) in one batch call, and a maximum of 1000 applies when reading them. Each create input names a `from` record, a `to` record and the `types`; each read input is just an `id`; each archive input pairs one `from` record with a list of `to` records. These calls are `batch/create`, `batch/read` and `batch/archive` in HubSpot's v4 associations API, covered by the `hubspot` plugin in Anthropic's `claude-tag-plugins` repository.

```
# POST under /crm/v4/associations/{from}/{to}/batch/
batch/create   {inputs:[{from:{id}, to:{id}, types:[...]}]}
batch/read     {inputs:[{id}]}
batch/archive  {inputs:[{from:{id}, to:[{id}]}]}
```